**Q: Our company's Claude doesn't have the "Memory from chats" setting my friend has. Can I still bring my memories over from another AI assistant?**

Yes. Check your settings first. If you see **Memory** in **Settings > Capabilities**, or a **Generate memory from chat history** setting in the updated Settings layout, you're on Claude's legacy memory experience. A small number of Team and Enterprise organizations still use it. **Settings > Memory**, or **Memory from chats** in **Settings > Your Claude**, marks the new experience, which your friend has.

Legacy users can bring memory over from other AI providers with Claude's built-in import flow, on the web or in Claude Desktop. Imports are experimental, so Claude may not always incorporate imported memories successfully.